**I thought context editing only handled tool results. Is there anything for old thinking blocks?**

There is a second strategy for exactly that. Thinking block clearing, `clear_thinking_20251015`, is part of context editing on the Claude API (beta), and it helps you manage both context and prompt caching in conversations that carry thinking blocks from earlier turns. You add it to the same `edits` array and use the same beta name. This Python SDK request keeps thinking for the last two assistant turns, counting the one in progress:

```python
client = anthropic.Anthropic()

response = client.beta.messages.create(
    model="claude-opus-5-6",
    max_tokens=16000,
    messages=[{"role": "user", "content": "Help me plan a schema migration"}],
    betas=["context-management-2025-06-27"],
    context_management={
        "edits": [
            {
                "type": "clear_thinking_20251015",
                "keep": {"type": "thinking_turns", "value": 2},
            }
        ]
    },
)
```